**We wrote a dozen Claude API tools before hearing about programmatic tool calling. None of them say who may call them. How are they treated, and what else could we choose?**

They are treated as `["direct"]`, the default when a tool definition omits `allowed_callers`. Programmatic tool calling lets Claude call your tools from code running in a code execution container, and that field selects one of three settings:

- `["direct"]`: Claude is guided to call the tool directly, as in traditional tool use.
- `["code_execution_20260120"]`: Claude is guided to call it only from within code execution.
- `["direct", "code_execution_20260120"]`: Claude may take either route.

Calling from code needs the code execution tool at version `code_execution_20260120` or later and a supported model such as `claude-opus-5-6`. The setting is guidance to the model, so your client should still be able to handle a direct call to any tool.